Halfway through a task, Marcus, a product manager who uses a coding assistant to pull data from his team's tracker, hits a snag. The connected service wants him to log in at the moment Claude tries to use it, and he wonders how he will be told.

Claude Code 2.1.349 added a sign-in prompt for this case. The prompt appears when authentication is requested during a tool call, which is the step where Claude invokes one of a service's tools. Two kinds of connection can trigger it: an MCP server, meaning an external server that supplies tools to Claude Code, and a claude.ai connector. Whichever of the two links Marcus to his tracker, on 2.1.349 a request for authentication in the middle of the call brings up a prompt for him to sign in.